The operations lead at a twelve-person wealth management firm keeps hearing the same complaint: the firm already pays for good software, yet advisors still copy information between systems by hand before and after every meeting. She does not want to replace those systems. She wants something that works with them.

Claude for Financial Advisors is an Anthropic offering built around that idea. It connects Claude to the tools an advisory firm already runs on, and it comes with ready-made workflows for four jobs: meeting prep, follow-ups, updates to the CRM (the firm's client relationship system) and compliance checks. Because the workflows are ready-made, she would start from routines that already exist for those tasks. Anthropic's on-demand webinar "Inside Claude for Financial Advisors" walks through how it works and how a firm gets started.